# Runbook: submitting 400 building inspection photos to Claude

The goal is a single report that draws on a whole site visit. The Claude API allows many images in one request and analyzes them jointly, but a batch this large meets several limits. Work through these steps in order.

1. **Check the model's image count.** A model with a 200k-token context window takes at most 100 images per API request, so 400 photos need at least four requests. All other models take up to 600. The claude.ai app is not an option for a single submission, because it stops at 20 images per message.

2. **Check total request size.** The first-party Claude API caps a request at 128 MB, and other platforms set their own limits. This ceiling can arrive well before the image count does.

3. **Resize before anything is uploaded.** Requests with more than 20 images fall under a stricter per-image dimension limit. Bringing both sides of each photo to 3,000 px or less satisfies it on every platform. The alternative is to split the job into requests of 20 or fewer image and document blocks, which gives up the joint analysis of the full set.

4. **Upload through the Files API.** Each upload returns a `file_id`, and referencing that ID in place of base64 data keeps the payload small. Amazon Bedrock and Claude Models on Google Cloud (Google managed) accept only base64 sources, so this step does not apply there.

5. **If the request still fails, shrink further.** Many large images can break a request below 600 even with `file_id` references. Reduce dimensions or file sizes, for example by downsampling, and upload again.